A server address identifies one kind of stored credential in a Claude Managed Agents (beta) vault, and a variable name identifies the other. For the address case, an agent that connects to `https://mcp.slack.com/mcp` during a session has the matching token injected automatically. That address is held in `mcp_server_url`, the key for MCP credentials of type `mcp_oauth`, `static_bearer` or `wag`. For the variable case, the environment variable's name goes in `secret_name`, the key for `environment_variable` credentials.